Technical writer Amara repeats a setup command from last week to add the Claude Code documentation MCP server, and Claude Code answers that the server already exists.

The error means a server with that name is already registered at the same scope. A scope is the level an entry applies to: local (you, in this project), project (the repository's `.mcp.json`) or user (all your projects). She can pick a different name, or delete the existing entry first:

```bash
claude mcp remove claude-code-docs
```

If the same name is registered at more than one scope, `remove` reports `exists in multiple scopes`. Adding `--scope` tells Claude Code which copy to delete:

```bash
claude mcp remove claude-code-docs --scope local
```

With the old entry gone from that scope, she can run her `claude mcp add` command again.